A high school biology teacher named Odette is rebuilding a unit on genetics. Her material is in four formats: a written lesson plan, a spreadsheet of quiz scores, a slide deck and a scanned-looking handout saved as a PDF. She wants help making sense of it all, and she wants any new file stored alongside the old ones.

Since everything is in her Google Drive, she can connect it to Claude through the Google Drive listing in the Claude marketplace. The listing states that Claude can read and analyze the content of Google Docs, Sheets, Slides and PDFs, which matches her four file types. It also says that Claude can upload files directly to the user's Drive.

Odette selects "Add to Claude" at claude.com/marketplace/plugins/google-drive, asks Claude to analyze the unit's files, and has it upload a new file to her Drive.